**How to bundle an MCP server in a Claude Code plugin**

A plugin can carry its own MCP (Model Context Protocol) servers, so that enabling the plugin gives Claude new tools.

1. **Choose where to define the server.** Put an `mcpServers` key either in `.mcp.json` at the plugin root or inline in `plugin.json`.

2. **Write the entry.** This `.mcp.json` defines a stdio server named `database-tools`:

```json
{
  "mcpServers": {
    "database-tools": {
      "command": "${CLAUDE_PLUGIN_ROOT}/servers/db-server",
      "args": ["--config", "${CLAUDE_PLUGIN_ROOT}/config.json"],
      "env": {
        "DB_URL": "${DB_URL}"
      }
    }
  }
}
```

3. **Use placeholders for paths.** `${CLAUDE_PLUGIN_ROOT}` becomes the directory where the plugin is installed, `${CLAUDE_PLUGIN_DATA}` becomes its persistent state directory, and `${CLAUDE_PROJECT_DIR}` becomes the stable project root. For a `stdio` server, Claude Code substitutes them in `command`, `args` and `env`. For `http`, `sse` and `ws` servers, it substitutes them in `url`, `headers` and `headersHelper`.

4. **Pick a transport.** Plugin servers support stdio, SSE, HTTP and WebSocket, although a given server may not support all four. They can reach the same environment variables that manually configured servers can.

5. **Enable the plugin.** Claude Code starts its servers automatically and offers their tools next to those of manually configured servers.

6. **Work out each tool's callable name.** It follows the form `mcp__plugin_<plugin-name>_<server-name>__<tool-name>`, and any character outside `A-Z`, `a-z`, `0-9`, `_` and `-` turns into `_`. If the plugin above is called `my-plugin` and the server exposes `query`, the name is:

```
mcp__plugin_my-plugin_database-tools__query
```